If a Haiku response has to run past 64K tokens, or the input exceeds a 200K context window, the previous-generation model is too small for the job. Those two ceilings belong to Claude Haiku 4.5, which Anthropic continues to serve. Work that fits inside them can stay on that model, as long as the code sets thinking manually with `budget_tokens` (extended thinking) and leaves out `effort`, a parameter that Claude Haiku 4.5 lacks.